# Decision guide: does the request name a flow?

`/add-commerce-flow`, a command in the commerce-builder Claude Code plugin from anthropics/commerce-agents, adds one flow to an existing agent. What it does depends on the request.

**The request is for cart, checkout or UI.** These are not flows in the commerce-agents reference. All agents carry such tools, governed by the static prompt and the tool descriptions, so "add cart" or "add UI" becomes a check of the base tools followed by eval cases that pin their behavior. For a shopping agent those tools are `get_cart`, `add_to_cart`, `update_cart_item`, `remove_from_cart`, `checkout`, `get_preferences`, `get_fulfillment_options`, `load_skill` and `present_suggestions`, with `present_disclosure` included when `enable_disclosures` is set.

**The request names a shopping flow.** It goes into a shopping agent. Three examples show how needs map to names:

- For planning, choose `planning-goals`, which calls `search_products` and presents through `present_plan` and `present_guide`.
- For memory across sessions, choose `memory-personalization`, which runs `save_memory` and `recall_memories` over a `MemoryStore` and has no presentation tools.
- For order care, choose `customer-care`, which reads with `get_orders`, `get_order_status` and `search_policies` and presents through `present_order_status` and `present_guide`.

The other two shopping flows are `search-discovery` and `purchase-research`.

**The request names a merchant flow.** It goes into a merchant agent, and the choices are `performance-insights`, `catalog-listings`, `inventory-operations`, `pricing-promotions` and `marketing-campaigns`. In a project that has both roles, the flow name picks the agent.

**The name is missing or unrecognized.** The command directs Claude to list all ten flows, shopping and merchant separately, and ask the user to choose.